The required `authorization_token` field of a `github_repository` resource in Claude Managed Agents (beta) takes a GitHub Personal Access Token (PAT) that has access to the repository being mounted. For fine-grained PATs, the permission level decides what the session can do:

- `Contents: Read` allows cloning and nothing more.
- `Contents: Read and write` allows pushing changes and creating pull requests.

Generating pull requests additionally requires GitHub MCP server access.